Alerts from risk detection, the daily review of agent sessions on a self-hosted Claude Managed Agents server, arrive by email. To enable them, configure the server for email by connecting a mail server, which you do once. From then on, you are notified when a daily check finds high-risk sessions or pauses an agent.